**Q: I'm about to swap the argument order on a slash command my whole team uses, and I'm dropping a flag while I'm at it. How do I write that up so nobody gets caught out?**

Mark it in two places, as the sample changelog comment in Anthropic's plugin-dev command-development skill for Claude Code does. In the changelog, each incompatible change starts with the prefix "BREAKING:". A migration note then sets the old invocation next to the new one and names the replacement for the removed flag. These excerpts come from the sample, which describes an illustrative command:

```markdown
  v2.0.0 (2025-01-01):
    - BREAKING: Changed argument order
    - BREAKING: Removed deprecated --old-flag

MIGRATION NOTES:
  From v1.x to v2.0:
    Old: /command arg1 arg2 --old-flag
    New: /command arg2 arg1

  The --old-flag is removed. Use --new-flag instead.
```

Both parts sit in the HTML comment inside the command file.